**Q: Official MCP extension for skills: identifier and repo?**

The identifier is:

```
io.modelcontextprotocol/skills
```

This is the official Skills extension for the Model Context Protocol (MCP). The Skills Over MCP Working Group maintains it in the GitHub repository `modelcontextprotocol/ext-skills`, at https://github.com/modelcontextprotocol/ext-skills.

The extension concerns agent skills, which are rich, structured instructions for agent workflows, and comes from the group that defines how those skills are discovered, distributed, and consumed through MCP. The `ext-skills` repository holds the specification along with the working group's own documents, including the decision log that tracks changes to the extension.